Firing the extension trigger takes two conditions in the model × effort cost walk for a Claude app. The top row's low-effort cell must fail the eval's quality floor, and that row's passing cells must be priced near the extension tier, the model tier kept above the grid. When both hold, the extension tier's low-effort cell is probed before the walk stops. No other path recovers a tier that the cost-plausibility screen wrongly excluded. The tier's cost is projected from an effort-matched token profile.